A bakery owner spends a week costing a new menu with an assistant that condenses older discussion into a summary. The same summary now opens every request, and the developer wants the cached portion of the prompt to extend through it.

The summary arrives as a `compaction` block from on-demand compaction, a beta Messages API feature that needs the `compact-2026-09-04` header on every request carrying the block. Prompt caching works with it: setting `cache_control` on the `compaction` block places a cache breakpoint after the summary. The block's `content` and `signature` must stay as the API returned them, since changing either causes a 400 error.

Caching also affects the size estimate that decides when to compact next. `input_tokens` counts only tokens after the last breakpoint, so the app adds `cache_read_input_tokens` and `cache_creation_input_tokens` along with `output_tokens`.